spiffe-helper is the tool that maintains the identity token in the file-based setup for Idira Secure Workload Access (SWA) and the Claude API. It fetches a JWT-SVID, the short-lived token carrying the workload's SPIFFE ID, from the SWA Agent, writes it to a file, and replaces it before it expires. The Anthropic SDK reads that file. To fetch the JWT-SVID in your own code instead, use a token provider.